**Q: New admin here. When someone's login to our inference provider or a connector expires in Claude Desktop, how do they find out? And do background coding jobs get signed out?**

Claude Desktop v1.17377.1 (2026-06-30) improved expired sign-in handling for third-party inference providers and connectors, as a change for third-party (3P) deployments. After that release, a sign-in prompt appeared whichever credential type had expired. Connector authentication errors were shown in two places, in Settings and inline in chat, with a Reconnect action. As for background work, the release made background Code sessions stay signed in across a credential refresh, so the refresh itself did not sign them out.